Gustavo already scans plugin entries on pull requests, but he wants a nightly pass over everything in his marketplace, and his infrastructure lead asked how untrusted repositories get fetched onto the runner.

By default, the scan-plugins action in anthropics/claude-plugins-community targets external marketplace entries that changed versus `base-ref`. Setting `scan-all-external: true` makes it target all external entries instead, which is the nightly full-sweep mode. For each target it fetches the pinned SHA into an isolated temp dir, using the same SSRF allowlist, quoting and `--` discipline as the companion validate-plugins action. Nothing is checked out for the review: the files are read from git objects.

```yaml
        with:
          anthropic-api-key: ${{ secrets.ANTHROPIC_API_KEY }}
          scan-all-external: true
```